**Worked example: notifications around a large purchase order in StockPilot**

Suppose Claude, running as the StockPilot inventory agent from Anthropic's cwc-workshops repository, is handling a hypothetical purchase order (PO) worth $30k. The notify-templates skill settles both what the supplier email says and who else hears about the order.

The email to the supplier comes from a fixed template. Its subject carries the PO number, quantity and SKU, and its body asks the supplier to confirm quantity, SKU, product name and unit price before giving a requested delivery date and an expedite note:

```
Subject: PO {{po_id}} — {{qty}} × {{sku}}

Hi {{supplier_name}},

Please confirm PO {{po_id}} for {{qty}} units of {{sku}} ({{product_name}}) at ${{unit_price}}/unit.
Requested delivery: {{requested_date}}. {{expedite_note}}

Thanks,
StockPilot
```

Next comes routing. A single PO over $25k goes to the purchasing lead, so this one qualifies, and the notice travels by DM or email rather than the channel. A deviation from the scored supplier or consideration of a new supplier would have brought in the purchasing lead as well.

Because this goes beyond the default `ops` channel, Claude adds one line saying which threshold was crossed, here the $25k single-PO threshold.

Finance depends on a separate test. If this supplier's open POs stood at $40k, the new order would bring the balance to $70k, and Finance would hear nothing, since nothing routine goes there. Had they stood at $80k, the balance would reach $110k and exceed the $100k limit for one supplier, which does trigger a Finance notification. Suspected duplicate POs are the only other trigger.